A junior associate is asked in a meeting where the 32.5% in a company preview came from, and he needs one place that shows the result, the arithmetic and the inputs together. The earnings-preview-single skill in the S&P Global plugin (Anthropic's financial-services repository) creates such a record at the end of Phase 6, its verification and calculation step. Claude is instructed to write all derived values to `/tmp/earnings-preview/calculations.csv`, with five columns: ticker, metric, value, formula and components. Each row therefore pairs a figure with how it was computed and the raw numbers behind it. The skill says that this file "becomes the single source of truth for all numbers in the report." Its sample begins:

```
ticker,metric,value,formula,components
D,gross_margin_Q3_2025,32.5%,gross_profit/revenue,"gross_profit=1238100000,revenue=3810000000"
```